An export of an entire Claude Team or Enterprise organization's data is run from Organization settings > Data and privacy. The person who runs it won't find an "Export data" button among their personal settings, and that absence is expected, since the organization-wide export takes its place for them. The role that works this way is the Primary Owner.